**How to move an existing agent onto Claude Managed Agents (Python)**

These steps apply to an agent built as a Messages API loop or on the Claude Agent SDK. Claude Managed Agents is in beta (header `managed-agents-2026-04-01`), and on Amazon Bedrock parts of the procedure don't apply as written.

1. Create an environment that has the networking and runtimes your agent depends on.
2. Carry your system prompt and tool selection over to an agent definition.
3. Swap your loop for a session. Create it with `client.beta.sessions.create()` (`POST /v1/sessions`) and read its events with `client.beta.sessions.events.stream()` (`GET /v1/sessions/{session_id}/events/stream`).
4. Upload any local files that the agent reads through the Files API, then mount them as `resources`.
5. Run custom tool handlers in the event loop, answering `agent.custom_tool_use` events.
6. Try a test session before production traffic goes to the new flow.

This Python SDK code shows step 3, given an `agent` and an `environment` already created:

```python
session = client.beta.sessions.create(
    agent={"type": "agent", "id": agent.id, "version": agent.version},
    environment_id=environment.id,
)

with client.beta.sessions.events.stream(session.id) as stream:
    client.beta.sessions.events.send(
        session.id,
        events=[
            {
                "type": "user.message",
                "content": [{"type": "text", "text": "What's the weather in Tokyo?"}],
            }
        ],
    )
    for event in stream:
        if event.type == "session.status_idle":
            if event.stop_reason and event.stop_reason.type == "end_turn":
                break
```

Agent SDK users have extra porting to do. A workflow that relied on plan mode becomes a planning-only session followed by a second session that executes the plan. Slash commands and output styles are handled in your own code, ahead of sending `user.message` or once `agent.message` has arrived, and a `max_turns` cap becomes a client-side turn count.